Samuel learns that a plugin in his construction firm's Claude Enterprise organization carries a file with a vendor login. He changes the password at once, but he can't delete the plugin until the replacement build is ready next week.

As a stopgap, he sets the plugin to **Not available** for everyone in Claude's **Organization settings**, using **Default access** in its row menu on the **Inventory** tab or **Plugins** page. He does the same for groups with their own **Group access…** setting, and for any outer plugin whose folder contains or contained this plugin's folder. This hides the plugin from members but deletes nothing, so the file remains until the plugin is deleted and added again. One exception applies: a plugin that an admin added in Claude Tag can still load when Claude works in a Slack channel.